**Only got some of our projects back from the Claude chat project analytics call. Do I just send `page=2`?**

A page number won't do it, because Get Chat Project Usage paginates with a cursor. Take the opaque `next_page` string from the response and pass it as the `page` query parameter of your next request. Here `$NEXT_PAGE` holds that string:

```bash
curl -G https://api.anthropic.com/v1/organizations/analytics/apps/chat/projects \
    --data-urlencode "page=$NEXT_PAGE" \
    -H 'anthropic-version: 2026-10-21' \
    -H "Authorization: Bearer $ANTHROPIC_API_KEY"
```

Repeat until `next_page` comes back null, which means there are no more results. Page size is set by `limit`, from 1 to 1000 with a default of 100. This Claude API endpoint needs a Claude Enterprise plan and a key with the `read:analytics` scope.